**We already use Code Review on our pull requests. Isn't the security-guidance plugin the same thing?**

*I assumed one replaced the other. I was also hoping the plugin would sweep our old codebase.*

They are companions that act at different moments. The security-guidance plugin works inside a Claude Code session, where Claude reviews and fixes its own changes as it writes them. Code Review runs later, on pull requests. The plugin cuts down the number of issues that make it into a PR, and Code Review catches the ones that still get there.

As for the old codebase, the plugin isn't the tool for that sweep. Its reviews target the changes Claude is writing, and they are not a scan of code you already have.